**The Claude Code sign-in token for an Enterprise Admin Console organization**

The sign-in token is what Claude Code in the terminal receives when a developer signs in to an Enterprise Admin Console organization and approves the sign-in in their browser. It can read two things: the developer's profile, and the Claude Desktop configuration that applies to that developer. The configuration includes the organization's **Connection** settings, which name the inference provider or gateway. The token can't run a model.